`deletion_protection = false` must be applied alone in the Anthropic Terraform provider, before the change that destroys or replaces a protected resource. Start by setting only this and applying it:

```hcl
deletion_protection = false
```

Next, destroy or replace the resource. If you replaced it, turn protection back on and apply once more:

```hcl
deletion_protection = true
```